A family office adviser splits her week between listed stocks and stakes in private companies. Quick answers from an AI tool mean little to her unless she knows whose research sits behind them.

A partner statement on Anthropic's Claude for financial services page speaks to that concern: "Investors need AI they can trust — and trust starts with the data behind it." It says Morningstar and PitchBook bring decades of independent, analyst-backed intelligence to Claude, so that users get better answers as well as faster ones. The stated aim is an intelligence layer that powers smarter decisions across public and private markets, which covers both halves of the adviser's work. The claim of better answers is the partner's own.